`CMA_SANDBOX_WORKSPACE_KEEP` is a `.env` variable for self-hosted Claude Managed Agents on Docker Compose that sets how long an idle session keeps its `/workspace` volume. It takes days or hours, such as `30d` or `12h`:

```
CMA_SANDBOX_WORKSPACE_KEEP=30d
```

The standard schedule removes the volume of an idle session with no tool call waiting 7 days after its last turn. A session waiting for your client or a worker to answer a tool call keeps its volume for as long as it waits.